**Fixed-budget thinking and missing effort fields in gateway requests**

A gateway operator may notice Claude Code requests that ask for thinking with a fixed budget, not adaptive reasoning, and that omit effort and context management fields while still including mid-conversation system messages. That combination is what Claude Code produces for a model ID it doesn't recognize, a gateway alias being the typical example. It applies to connections in the Amazon Bedrock or Agent Platform format and to sessions signed in to a Claude apps gateway.